"Which port do I open, and for which addresses?" The network administrator at a ski resort asks this after hearing that a snow-report agent will run its commands on a machine in the operations building.

No inbound port is needed. A self-hosted sandbox in Claude Managed Agents (an environment created with `config.type: "self_hosted"`) uses outbound-only connectivity, and Anthropic never dials into the resort's network.

Work reaches the machine because a worker process there asks for it. The worker long-polls Anthropic's work queue, meaning it makes an outbound request and waits for work, then executes the tools locally. The developer starts it with the SDK's `EnvironmentWorker.run()` or with the CLI command `ant beta:worker poll`. The administrator's part is allowing those outbound connections, bearing in mind that tool inputs and outputs flow to Anthropic's control plane so that the model can see results.